Description and Discernment are paired competencies in the AI Fluency framework taught in Claude Academy's AI Fluency Framework Foundations course. Description helps you communicate your intentions clearly to an AI. Discernment, described as its flip side, helps you evaluate whether what comes back meets your needs. The two are not used once each and then set aside: they work hand-in-hand in a continuous feedback loop.